Which entries can stay privileged on a log without a flag for the attorney? Legal-advice exchanges between client and outside counsel qualify if no third party is copied, as do clearly legal (not business) exchanges with in-house counsel absent third parties, work product prepared by or for counsel in anticipation of litigation, and control-group discussion of legal strategy. In-house communications lose this unflagged ✅ status where the jurisdiction is outside the US or EU regulators are involved. That list and its exception come from the privilege-log-review skill in the litigation-legal plugin of Anthropic's claude-for-legal repository.